**Requests fail after new network equipment arrives**

The week a new filtering appliance went in, Rosa's developers began to see their Claude Code session requests fail with this error:

```text
proxy unavailable: the Anthropic API could not be reached
```

Their sessions run behind a self-hosted Agent Proxy, and Rosa, the IT lead, has a set order of checks for this error. She first confirms that the proxy's machine can reach the Anthropic API. She also confirms that no device removes headers or query parameters, which makes the new appliance worth a close look.

Then she runs `claude self-hosted-agent-proxy doctor` as the proxy's account and reads the `API:` line. If it fails, she applies the fix for its message. If it passes, she contacts her Anthropic account team.